**A long pause, another workspace or a different opening**

About 1 hour after the last request routed directly to a fallback model, that routing lapses, and each request it serves restarts the count. It doesn't carry over to a second workspace. It also needs the request to name the same model as before and to begin with identical `system`, `tools` and messages. These are the duration, scope and match rules of sticky routing in the Claude API's server-side fallback beta.